A homeowner using a garden-design app writes "Are lavender and rosemary fine together?" while her 3D layout is still generating. The app, built on `claude-opus-5-6` with async tools on the Claude Messages API, is holding Claude's `wait` call (leaving it unanswered) and queues her question until the layout ends.

It should stop holding at once. One `user` message then carries the answer to `wait`, any late results (further `tool_result` blocks for earlier calls), and her own text last.

Because the layout call stays running, Anthropic recommends ending the wait answer's `content` with a space and then this text:

```text
If a message from the user follows that you have not answered and it needs a tool call, make that call now. Otherwise write your reply in a response with no call, even if you can only say that the work is still running. Do not call wait in that response.
```